**I've written all five decision rules for my Claude API latency search: wait and percentile, quality bar, cost limit per task, difference in seconds, tie-break. Am I clear to start comparing?**

Nearly. A measured latency search (many latency changes weighed on an eval) settles three more matters together with those rules:

- **Set-aside tasks:** whether some tasks are held for the final re-run, done only if both sets keep enough tasks for your chosen percentile.
- **Total concurrency:** fixed for the whole search, unless concurrency or items per request is the lever, in which case the whole job is timed at production's concurrency.
- **A baseline that fails the quality bar:** the first job becomes finding a configuration that clears it, which then serves as the baseline.